**A paused run can still time out**

Leaving a Claude Managed Agents workflow run (beta) paused, for example after the session reaches its budget, doesn't preserve it indefinitely. Time keeps counting against the run whether or not it is working. The allowance is 24 hours unless the agent that wrote the workflow program chose another value, and a client can't read that choice from any event. This allowance is the run's lifetime, and a run that uses it up, paused or not, ends with `timeout_error`.